**Q: Does shrink keep `revoked.txt` updated for me? Any catches? (openshell-policy, claude-quickstarts)**

Mostly. Shrink, the agentpolicy step that turns access sessions stopped using into a diff of `policy.yaml`, adds a `revoked.txt` line in the same diff for each destination it removes. That file lists the destinations promote must not offer back. There are two catches. When two rules reach one destination and only one of them goes, nothing is listed, and promote will offer the removed rule again. Matching in `revoked.txt` is also done on the text, so a line with a wildcard host does not match the hosts under that wildcard.